**`status: "async_launched"` in the Claude Code `Agent` response**

`"async_launched"` is the `status` in the `Agent` tool's `tool_response` for a background subagent, whereas foreground subagents report `"completed"`. The tool returns when the task moves to the background: immediately for a background launch, or at the moment of transition when Claude Code backgrounds a foreground task mid-run. Because of that timing, the response that a PostToolUse hook receives has no usage fields. Alongside `status`, it contains `agentId`, `description`, `prompt`, `outputFile`, and `resolvedModel`.

```json
"status": "async_launched"
```